Having just added a new plugin to Claude, a wedding planner named Elise stares at the empty message box. She doesn't know how to phrase a request that will put it to use.

For Jetpost, the plugin she installed from the Claude marketplace, the listing supplies ordinary sentences under "Try asking Claude." They include:

- "Send this plan to my team on Jetpost."
- "Save what we decided today so I can pick it up in ChatGPT."
- "What did my team say about the launch note?"

Each lines up with a feature that the listing describes. The first messages teammates, whose Jetpost inbox receives the note. The second uses shared AI memory, one place for decisions that any AI assistant can read. The third relies on Claude reading teammates' replies. Elise can begin with the first once her seating plan is finished.